**Avoiding full-history uploads from a Java chat backend**

Each turn of a lengthy Claude conversation normally uploads everything said so far. Message threads, a beta option on `POST /v1/messages`, let the server hold the conversation briefly, and Java code can use them without writing the `thread` field itself. From Java SDK release 3.2.0 on, one call creates a helper: `client.beta().messages().thread(ThreadCreateParams.builder()...build())`. A question such as a shipping inquiry is then passed to `thread.send("...")`; the first call creates the thread and later ones continue it.